Rashid builds internal tools for a language school and wants one particular bucket to be attachable only to a certain set of Anthropic workspaces, those that share one user profile.

The optional `user_profile_id` argument does this. It belongs to `anthropic_beta_external_storage`, the resource in the public beta Anthropic Terraform provider for a bucket in the organization's own cloud account that Anthropic writes inference data to. Setting it binds the storage to a user profile, with two consequences: the storage can be attached only to Workspaces with that profile, and the bucket's setup must name the same ID.

Rashid should settle on the profile before the first apply. The binding can't be changed later, and the argument cannot be updated in place. Editing `user_profile_id` in Terraform replaces the resource, meaning that it is destroyed and re-created.